For material on scvi-tools beyond the skill's own reference files, there are four places to look. Documentation is at https://docs.scvi-tools.org/, and tutorials are at https://docs.scvi-tools.org/en/stable/tutorials/index.html. The Model Hub is on Hugging Face at https://huggingface.co/scvi-tools, and issues are on GitHub under scverse/scvi-tools. These links form the "Key Resources" list of the scvi-tools skill in Anthropic's bio-research plugin.